**Q: I know what I want done with my Spotify ads, but I don't know the API. What in the Spotify Ads API plugin handles that translation?**

That job belongs to an agent named `spotify-ads-request-builder`, which comes with the Spotify Ads API plugin listed in the Claude plugin marketplace. Its description reads: "Use this agent when the user describes an advertising task in natural language and needs it translated into Spotify Ads API calls." The starting point is your own everyday description of an advertising task, and the agent's role is to convert it into the corresponding calls to the Spotify Ads API.